**Did Claude turn up anything new for the Audience Strategies music report, or was it only summarizing interviews?**

Founder David Boyle credits it with a new finding. "Claude helped us uncover a previously unexplored therapeutic dimension of electronic music," he said in Anthropic's case study on Audience Strategies, the company behind the annual "State of Electronic Music" report. Claude connected comments about neurodiverse communities gravitating toward electronic music with discussions about sound system experiences. Those insights led to new research initiatives exploring how specific BPM (beats per minute) ranges may create supportive environments for neurodiverse individuals. The case study frames this effect as something being explored, using the word "may."